After a website relaunch, a freelance consultant inherits a client's ad accounts and does not trust the numbers. She wants to know whether purchases and leads are being counted properly before she reports a single result.

Adspirer Marketing Analytics, a Claude plugin made by Adspirer, includes the skill `adspirer-analytics-conversion-tracking` for this check. Conversion tracking is the setup that records when an ad leads to an action such as a sale. According to the plugin's listing, the skill audits and grades that tracking across Google, Meta, LinkedIn and other channels, plus GA4 (Google Analytics 4), Tag Manager and the Meta Pixel. The listing says to use it when the user asks whether tracking is set up correctly. The consultant can ask Claude exactly that and receive a graded audit, while the client's accounts stay unchanged because the plugin is read-only.